**How do I turn a piece of Java code into a tool for Claude's tool runner?**

In the Anthropic Java SDK, you call `BetaRunnableTool.of`, imported from `com.anthropic.helpers.BetaRunnableTool`. The tool runner is a beta SDK helper that executes tools when Claude calls them and sends the results back. `of` takes two arguments: a class describing the tool's input, and a lambda that runs on each call. The SDK parses Claude's input into an instance of that class, so the lambda simply reads its public fields.

```java
BetaRunnableTool getWeather = BetaRunnableTool.of(
    GetWeather.class,
    input -> BetaToolResultBlockParam.Content.ofString(
        input.location + " in " + input.unit));
```

Here `GetWeather` is an input class you write, declaring `public String location` and `public String unit`, which the lambda reads as `input.location` and `input.unit`.